**`config.networking` in a listed environment**

`config` holds an environment's settings in the example response of List Environments (`GET /v1/environments`), a beta method of the Claude API. There it has `"type": "cloud"` and includes a `networking` object whose own `type` is `"limited"`. That object sets `allow_mcp_servers` to false and `allow_package_managers` to true, and its `allowed_hosts` list has the single entry `api.example.com`. These are example values. The excerpt omits `packages`.

```json
"config": {
  "networking": {
    "allow_mcp_servers": false,
    "allow_package_managers": true,
    "allowed_hosts": ["api.example.com"],
    "type": "limited"
  },
  "type": "cloud"
}
```